Extracting dates from contracts is a different job from deciding what those dates mean for a negotiation, and the two need not run with identical settings. In a Claude API application, the requests that handle the extraction can use a model and effort level matched to that work, while the main agent keeps its own. These helper requests are subagents. Whether their settings were right shows in the time, quality and cost of the complete task, not in how one extraction performed alone.